**Q: Which Claude plans get Personal Finance? Any country limits?**

Anthropic's announcement of November 5, 2026 named three plans, Pro, Max, and Ultra, and one country, the US. It said that Personal Finance in Claude would start rolling out in beta that week on those plans. Personal Finance is the read-only feature for connecting bank and card accounts and asking Claude about your money. The wording described the start of a rollout, and Anthropic told users to open Personal Finance when they see it in the sidebar.